**Q: Our practice is set up with an aggressive enforcement stance, but on one matter we want to go gently. Where would the ip-legal plugin record an exception like that?**

It goes in the "Matter-specific overrides" section of that matter's `matter.md`. The matter-workspace skill in Anthropic's claude-for-legal repository describes this section as holding any deviation from the practice-level posture that applies to this matter and only this matter. The template gives three illustrative examples:

- "Enforcement posture: measured here even though house default is aggressive — counterparty is a key channel partner."
- "Approval for assertion: extra sign-off from marketing required before any letter goes out."
- "Clean-team: matter files not readable even with cross-matter context on."

The first matches your case. Cross-matter context, in the third, is the practice-level flag that governs reading across matter folders.